**Same agent, different approval rules for each kind of tool**

Two toolsets in one agent can behave differently even though neither was given an approval rule. In the Amazon Bedrock beta of Claude Managed Agents, memory calls then proceed unapproved, which is `always_allow`. Built-in tools and MCP tools fall under `auto`, where a call may run, wait or be denied, and they fall back to `always_ask` in places where `auto` isn't available. These values fill in only when you leave the policy out of the toolset's `default_config`, which is why they are called the permission policy defaults.